Resyncing with SCIM in Claude Enterprise cascades to child organizations. When multiple organizations that use SCIM provisioning, which syncs members and groups from an identity provider, sit under the same parent organization, resyncing one of them triggers resyncing in the others. Sandbox organizations that share the same parent are included. Admins should consider this before triggering a manual resync.